**Q: Someone told me Carta Healthcare runs Anthropic's models through Amazon Bedrock. True?**

True, according to Andrew Crowder, VP of Engineering at Carta Healthcare. In a testimonial on Anthropic's healthcare solutions page, he says the company's implementation of Anthropic models via Amazon Bedrock "has allowed for rapid and secure deployment of the newest models." He credits this with unlocking Carta Healthcare's hybrid intelligence AI system. That system is aimed at clinical data abstraction, which means pulling clinical data out of a patient's medical record. Crowder says it is turning into "a complete re-invention of understanding a patient's medical record" for that purpose.